**An image under 1568 px can still be downscaled**

Neither side of a 1075x1520 scan reaches 1568 px, and the Claude API still resizes it to 924x1307 on some models. Likewise, a 1920x1080 screenshot ends up at 1456x819 where an edge-only calculation predicts 1568x882. Both results come from a cap of 1568 visual tokens, the unit of image cost: the resized scan costs 1551 and the resized screenshot costs 1560. That cap, paired with the 1568 px long edge, defines the standard tier, which applies to every Claude model outside Claude 4.7 and later.